**Telling an agent when not to call a tool**

Consider a read-only database tool that your application runs for a Claude Managed Agents (beta) agent. Claude needs to know that it retrieves rows, that it suits lookups and is the wrong choice for changing data, what each parameter means and changes, and which limits apply. Those four kinds of information (function, when to use or avoid it, parameter meaning and effect, caveats) all belong in the custom tool's `description`.

```json
{
  "type": "custom",
  "name": "db_query",
  "description": "Retrieves rows from the inventory database. Use it for lookups, not for changing data. The table parameter selects which table is read. Archived rows are not returned.",
  "input_schema": {
    "type": "object",
    "properties": {
      "table": {"type": "string", "description": "Table to read"}
    },
    "required": ["table"]
  }
}
```